If a captured set of brief Claude API exchanges turns out to hold zero thinking blocks, the model's behavior may explain it. Replaying such a set cannot test preserved thinking, since that check needs earlier thinking blocks to compare with their conversation. Adaptive-thinking models can skip thinking on short turns, and one that frequently does so at its default effort is Claude Fable 5.1.